**What Claude's GitHub integration leaves out**

The GitHub integration in the Claude apps lets you add repository content to a conversation or a project, but it skips four parts of a repository: commit history, pull requests, issues, and repository metadata. Claude doesn't see any of them after a repository is added. What it does receive is limited to file names, file contents, and branch content. Someone who wants Claude to edit code, run commands, and open pull requests in a repository should look at Claude Code.